The **Enterprise Frontier Safeguards** card in the Verification Portal signals what to do next when seeking access to this beta feature for Claude Platform on AWS. **Apply** means that you need to apply. **View** means that your company already applied. In that second case, check the application's page: clicking **Finish setup** takes you to the terms, and if it isn't shown, you wait for the decision.